**Can I cap Claude's spending in one noisy Slack channel without setting up that channel separately first?**

Yes. Claude Tag takes a per-channel limit on any channel, and the channel doesn't need its own scope (its own Claude Tag configuration) to get one. Go to `claude.ai/admin-settings/usage/claude-tag` and set it from the channel's row in the per-channel spend table.

There are three kinds of spend limit:

- **Organization-wide limit:** caps total Claude Tag spend across every channel.
- **Default spend limit:** applies to each channel that doesn't have a limit of its own.
- **Per-channel limits:** set on individual channels, in addition to the organization limit.

The organization-wide cap still applies after you give a channel its own limit.